For email rows, the canva-creator skill in Anthropic's small-business plugin has Claude write the whole email with no Canva involvement. The subject is at most 50 characters, specific and free of clickbait. The preheader is at most 90 characters and complements the subject without repeating it. The body is 100-250 words of plain prose: an opening line that earns the read, 1-2 paragraphs of substance, a single clear call to action (CTA) and a sign-off. It is presented like this:

```
Subject: <subject line>
Preheader: <preheader text>

<body text>
```